**When more IAM grants don't clear a Google 403 in Claude Tag**

Granting extra IAM permissions changes nothing if Claude's call keeps returning 403 for insufficient scopes. That response comes from a Google API that demands its own OAuth scope, which a Google Cloud identity connected through Claude Tag's federated agent access has no setting to request. Such an API needs a separate kind of connection, and if one channel ends up with both connections, their hosts shouldn't overlap. Gmail, Google Calendar, and Google Drive are APIs that behave this way.